**"System card" is just another name for the system prompt, isn't it? I see both linked for Claude Opus 4.8.**

They are separate documents with similar names. The system prompt page shows the prompt that Claude Opus 4.8 uses on claude.ai and the Claude apps. You can read it at https://platform.claude.com/docs/en/release-notes/system-prompts/overview#claude-opus-4-8.

The system card deals with something else: the safety evaluations and deployment decisions for Claude Opus 4.8. It is at https://www.anthropic.com/claude-opus-4-8-system-card.

Choose by the question you have. To see the wording the model runs with in the Claude apps, open the system prompt page on platform.claude.com. To learn how the model was evaluated for safety and what was decided about deploying it, open the system card on anthropic.com.